Either live data fetched via the Chronograph MCP (Model Context Protocol) or an uploaded Excel model can feed the private equity portfolio company reports made by the Chronograph GP plugin for Claude. Those reports include one-pagers, investor reports and quarterly updates for LPs (limited partners), in the form of fully styled HTML that is self-contained. The component that builds them is `chronograph-portfolio-company-one-pager`.